**My date parser chokes on `retry-after` from the Compliance API but handles the reset header fine. Aren't they the same value?**

They differ in both format and value. `retry-after` is a number of seconds to wait, while `anthropic-ratelimit-requests-reset` is an RFC 3339 timestamp for when the window resets and the full budget returns. An excerpt from a 429:

```http
HTTP/1.1 429 Too Many Requests
date: Tue, 21 Apr 2026 14:38:02 GMT
retry-after: 25
anthropic-ratelimit-requests-reset: 2026-04-21T14:38:25Z
```

The reset is 23 seconds after the response date, yet `retry-after` says 25, because it might include a small safety margin beyond the reset time. Read `retry-after` as seconds and honor it rather than computing your own wait from the timestamp.